**Null versus empty: reading an MCP scope restriction**

A parser that treats null and the empty string alike would confuse an unrestricted MCP server with one where no scope is permitted. In the Claude Compliance API (`GET /v1/compliance/activities`), an empty string signals a restriction allowing zero OAuth scopes, whereas null signals that there is no restriction or no managed authorization settings at all. Otherwise the value names the scopes, separated by spaces, that enterprise managed authorization (auto-connect) may request once the change applies. This field of the `mcp_server_managed_auth_updated` activity is called `allowed_scopes`.